Nadia worries that showing her agents the time will raise costs. The number changes on every request, and her log-analysis agents resend histories full of long tool results. The Claude Cookbook recipe "Multi-agent teams under latency pressure and budgets" shows a running clock without breaking prompt caching. Its Python agent loop sets the top-level `cache_control` on each Messages API call, which turns on automatic prompt caching and matters most for agents whose history fills up with tool results. The clock line, such as `[elapsed 252s]`, is appended at the tail, to the end of the newest user message, and earlier clock lines stay in the history. Everything before the new line is normally still a cache hit on the next call. The recipe says "normally", so a hit is expected but not guaranteed.